**The part authors are told not to skip**

An account of attempts, failures and changes is what the claude-code-playground entry template rates as the most useful part of "How it was built", the section where an author explains the making of a Claude Code setup, skill or demo. Authors are instructed not to leave it out. It appears alongside the model, the prompts and the transcript in the template of Anthropic DevRel's repository, under the label "Iterations".